Error CS8803 tells a C# developer that top-level statements must precede type declarations. It shows up in a `Program.cs` that uses the Anthropic C# SDK for the Claude API when a `record`, `class` or `struct` is defined above a statement such as `var client = new AnthropicClient()`. The fix is to move every type definition past the last top-level statement, to the end of the file.

```csharp
using System;
using Anthropic;

var client = new AnthropicClient();
Console.WriteLine(new Prompt("Hello, Claude"));

record Prompt(string Text);   // after the last top-level statement
```